"Is the contract-summary skill popular, or is it two paralegals running it all day?" The office manager at a law firm, who is the Owner of its Claude Team organization, needs to answer that for a partners' meeting, and a single number won't settle it.

Two figures on the skill's own page separate the cases. In **Organization settings**, she goes to the **Inventory** tab of **Plugins & skills** and opens the item. For Team and Enterprise organizations, the page of a plugin or skill opened this way shows **Users (30d)** and **Activity (30d)**. **Users (30d)** counts the distinct people in the organization who used the item in the last 30 days. **Activity (30d)** is the number of times the item was used in the last 30 days. Two users with 300 uses would point to the paralegals, while 40 users would show wide adoption.